A Claude skill's SKILL.md file needs its YAML fields enclosed between an opening `---` line and a closing `---` line, with every quotation mark paired:

```yaml
---
name: my-skill
description: Does things
---
```

Leaving out those two delimiter lines, or writing `description: "Does things` with no closing quote, breaks the YAML. Anthropic's "The Complete Guide to Building Skills for Claude" lists these as the common mistakes behind the upload error that reads "Invalid frontmatter."